Deciding which companies to query for funding rounds comes down to three cases in the funding-digest skill of the S&P Global plugin (anthropics/financial-services). A closed, inactive or otherwise non-operating company may have historical data but shows no new activity. A company owned by a parent yields zero rounds, so it gets only a context note such as "acquired by [Parent]"; it is marked `"Operating Subsidiary"`. A company marked `"Operating"` is safe to query. These values are read from the `status` field in the response of `get_info_from_identifiers`.